Halfway through a large oncology landscape, a licensing associate sees that the research allowance will run out before every rival is covered, and he fears ending up with notes and no deliverable. The asset-comps skill in the anthropics/life-sciences repository plans for this. If the budget set in its SKILL.md is reached during the Research phase, Claude is told to stop and record each competitor still short of its threat level's coverage under `gaps`.

It then shows the summary and moves to Phase 3 by setting `current_phase="synthesis"`, without waiting, with the gaps recorded. This rule holds on any run, attended or not. The skill gives its reasoning in one sentence: "A map with stated gaps is worth more than research with no map". The associate's work goes forward with its missing pieces named.